**Can Claude tell me what's in my Revolut X account and how one of my orders filled?**

Yes, through the Revolut X plugin, which is listed in the Claude marketplace on claude.com under the tagline "Manage your crypto portfolio". With the plugin added, Claude can look up the exchange balances of the signed-in user. It can also look up that user's orders, both working orders and finished ones. When you care about one order in particular, Claude can inspect that single order and its fills. The account data it reads belongs to whoever is signed in, so the balances and orders Claude reports are your own when you are the signed-in user.